Why does the credential script run even though the AWS login on the laptop is perfectly valid? Marisol, a data engineer using Claude Code with Amazon Bedrock, noticed this in her script's log and suspected a bug.

It is the intended behavior of `awsCredentialExport`, the Claude Code setting that runs a command printing AWS credentials as JSON. Whenever the key is set, Claude Code always runs the command, and it does not test the ambient credentials beforehand.

The related `awsAuthRefresh` setting works differently. Claude Code checks the current credentials against STS first, runs that command only if the check fails, and then reads the refreshed `.aws` directory:

```json
{
  "awsAuthRefresh": "aws sso login --profile myprofile"
}
```

Marisol should choose by what her flow does: `awsAuthRefresh` when it writes to `.aws`, and `awsCredentialExport` when it prints credentials.